**Q: Jamf has 285 Claude use cases fully up and running, right?**

A: Not quite. Anthropic's case study of Jamf, the Apple device management and security company, gives 285 as the number of documented use cases, and 98 of those were fully implemented. The two numbers measure different stages: one counts what Jamf had documented, and the other counts what it had finished putting in place. The 285 documented use cases came from all 16 of Jamf's departments during its Claude Enterprise rollout. The case study also says that Jamf reached this total without compliance exposure or ungoverned sprawl.